**When two issuer strings differ only slightly**

An extra trailing slash, an uppercase letter in the scheme or host, an explicit default port or a different percent-encoding all make two issuer strings unequal for an MCP client. The client is forbidden (MUST NOT) to smooth such differences away before it compares. It decodes the value from the `application/x-www-form-urlencoded` authorization response and then matches it, unchanged, against the issuer it recorded from validated metadata. This rule from the Model Context Protocol authorization specification, version 2026-07-28, governs the handling of the `iss` parameter.